**Which key and scopes do I need to read a plugin marketplace through the Claude API? I assumed only `read:plugins` would work.**

That scope works, but it is one of three options. The Get Plugin Marketplace endpoint of the Plugins API (`GET /v1/organizations/plugin_marketplaces/{marketplace_id}`), available to Claude Enterprise organizations, accepts these credentials:

- an Admin API key with the `read:plugins` scope
- an Admin API key with the `read:org_audit` scope
- a Compliance Access Key with the `read:compliance_org_data` scope

The third option has a condition: `read:compliance_org_data` is accepted only while the Compliance API is enabled. If the Compliance API is not enabled, use an Admin API key that carries either `read:plugins` or `read:org_audit`.